After a few weeks with the TRES Finance plugin for Claude Code, a consultant who keeps books for several crypto clients has hit a bug and thought of a new workflow she would like to have. She wonders where to send either one. The plugin has its own channel: the `tres-request-skill-update` skill, used directly in Claude Code.

It accepts feedback about any part of the plugin, namely bug reports, feature requests, skill improvements, new skill ideas, MCP issues or positive feedback. Her bug and her idea both qualify. The skill guides her through articulating clear, actionable feedback, then saves it via the TRES MCP, the connector bundled with the plugin, for the team to review.